**Q: Once the commerce-builder eval cases exist, what's the day-to-day loop? We change prompts fairly often.**

Step 4 of `/author-commerce-evals` (commerce-builder plugin, anthropics/commerce-agents) covers it. Cases run live with recording on, and each failure is reported with its scorer and a call on whether the agent or the case is wrong. CI replays those recordings against a baseline file of known failures kept beside them, so a new failure fails the build. After every prompt, skill or runtime change, re-record and refresh the baseline in that same change, which for your team means each prompt edit. Live runs are scheduled according to the run pattern in the commerce-evals skill.